**Briefing: Measuring Whether an Optimization Worked**

*Subject:* How Anthropic's article "Optimize code performance quickly" (October 6, 2025) treats performance measurement, with conventional methods and with Claude Code, its agentic terminal coding tool.

*Limits of profiling.* Profiling shows where an application's time is spent. The article says that it leaves unexplained why particular code paths are inefficient. Running it in production also calls for careful sampling, because the profiling could otherwise degrade performance further.

*Cost of load testing.* Load testing and benchmarking have three stages: simulate traffic to establish baselines, implement improvements, and measure changes in throughput and latency under simulated production load. The article states that accurate results need sophisticated environment setup and realistic data generation. Implementing changes, deploying to test environments and collecting metrics extends a project across multiple sprint cycles.

*What Claude Code is said to add.* Once bottlenecks are identified, Claude Code creates a step-by-step workflow covering test generation, validation of improvements and regression prevention. It can write benchmark code as well. The example prompt is "Optimize this payment processing function and benchmark results."

*Case: N+1 queries.* These problems arise when database calls are made inside loops. In the article's example, Claude Code scans for such loops, pinpoints the ORM (object-relational mapping) patterns behind them and applies eager loading or batch queries. Measurement is part of the sequence: it records how far the query count fell and how response time improved, and then generates tests to stop N+1 regressions. Composite indexes on frequently queried columns and Redis caching for repeated queries are examples of the additional optimizations that it typically identifies, according to the article.